`sox-testing` is a skill in the Finance plugin for Claude that generates SOX (Sarbanes-Oxley) sample selections, testing workpapers and control assessments. The listing says to use it when planning quarterly or annual SOX 404 testing, or when pulling a sample for a control. The controls it names are revenue, P2P (procure-to-pay), ITGC (IT general controls) and close.